**Q: How do I map a `thinking_dropped` path back to my own conversation array? Is it numbered before or after Claude removes things?**

It is numbered against the `messages` array exactly as you sent it. Take this entry from `input_transformations`, the Messages API response field enabled by the `thinking-binding-controls-2026-08-01` beta header:

```json
{"type": "thinking_dropped", "path": "messages.7.content.0", "reason": "prefix_binding_mismatch"}
```

It means the thinking block at `messages[7].content[0]` in your request body was removed from the request. On a preserved-thinking model such as Claude Fable 5.2, the reason `prefix_binding_mismatch` says the history before that block changed since it was created. Dropped blocks are not billed, whichever reason the entry gives.